**Q: Am I right that institutions running DHHS-supported human studies need written procedures for reporting unanticipated problems?**

Yes, according to the NIH/FDA protocol template included in Anthropic's clinical-trial-protocol skill. Citing 45 CFR 46.103(b)(5), the template states that institutions engaged in human subjects research conducted or supported by the Department of Health and Human Services (DHHS) must have written procedures for ensuring prompt reporting of any unanticipated problem involving risks to subjects or others. It names three recipients: the Institutional Review Board (IRB), appropriate institutional officials, and any supporting department or agency head. The statement appears in the instructions for Section 8.4.2, "Unanticipated Problem Reporting".